The `mcp_servers` parameter of the Claude API and the MCP helpers of the Anthropic TypeScript SDK are two routes to Model Context Protocol (MCP) servers. With `mcp_servers`, Claude connects directly to a remote server. It fits when the server is accessible by URL and tool support is all that's needed. The helpers in `@anthropic-ai/sdk/helpers/beta/mcp`, such as `mcpTools` and `mcpMessages`, are the choice when a project needs local servers, prompts, resources, or more control over the MCP connection.